The founder of a three-person startup codes with an AI assistant every working day and wants a bill she can forecast. She is deciding between paying per token and paying a flat fee.

Kashyap Coimbatore Murali's Claude Code ROI guide, in the `anthropics/claude-code-monitoring-guide` repository, advises that for regular Claude Code usage, Max subscriptions are often more predictable than API costs. The reason it gives is that individual developers can't control API optimizations like prompt caching, which makes subscriptions simpler for daily development work. The claim concerns predictability and simplicity, and the guide says "often," not always.

The guide lists two Max plans she could consider: Claude Max 5x at $100/month and Claude Max 20x at $200/month. API usage, by contrast, is pay-per-token and varies by model.